A newly hired CTO, Amara, discovers that her predecessor agreed to share the company's coding sessions with Anthropic. She wants to stop, and she has two questions: must she wait for some renewal date, and will stopping wipe what was already sent?

The arrangement is the Development Partner Program, Anthropic's optional program for sharing Claude Code sessions to improve its services, including model training. An organization can leave at any time, so Amara has no date to wait for. Leaving does not erase the past, however. Data that the organization previously provided is retained for up to two years.

If the account is on prepaid billing, an admin authorized to enter into agreements for the organization leaves through the Data privacy page in the Claude Console. After leaving, the organization can't rejoin from the Claude Console.